**From assistance to autonomy for 2.7 billion frontline workers**

Moving from assistance to autonomy for the world's 2.7 billion frontline workers is an aim that Anthropic shares with a workforce management partner, as stated in Anthropic's case study. At the time, that partner had fully autonomous hiring agents in development, meant to reason across systems and act for HR teams. "Claude models will power the intelligence layer behind every agent, workflow, and insight," said Salim Jernite, speaking of the Frontline OS and Copilot products and naming Anthropic a core partner. Jernite is Chief Product Officer of that partner, Fountain.